**Q: I put `Artifact` in my deny rules in Claude Code, then noticed tools named `mcp__claude-artifacts__*`. Can Claude get around my rule by calling those?**

No, your rule still holds as long as it is a bare one. The `mcp__claude-artifacts__*` tools publish, update, and read artifacts, which are the private, interactive pages that Claude Code publishes to claude.ai. Claude may call these tools instead of the `Artifact` tool. A bare `Artifact` rule, meaning the tool name written without parentheses, continues to apply in that case. This is true for deny rules, such as an `Artifact` entry in `permissions.deny`, and for ask rules, so a rule that makes Claude ask first carries over as well.